**Can I see traces of my Claude API calls in our observability tool without instrumenting every service?**

Yes. The Claude API supports OpenTelemetry, and it can emit a span, which is one traced operation, for each model request and for each tool use that it runs. That covers both Messages API requests and Managed Agents sessions. You view those spans in your observability platform, and your application code stays as it is.

The setup happens on the organization side. An admin adds a destination in the Claude Console, which tells the API the platform's OTLP endpoint and how to authenticate with it. The API then sends its spans to that endpoint.